Tomás runs operations for a small hosting company, and his Python agent on the Claude Agent SDK has a to-do list with four items: let the agent look up server status, stop it from running destructive commands, record what it does, and give it the day's maintenance notes at the start.

The list splits across two SDK primitives. Looking up server status is a capability the agent needs, so it belongs in a tool, a function in the model's tool list that the model calls whenever it decides to. He defines it with `@tool` and serves it through `create_sdk_mcp_server`.

The other three items are hook work. Hooks are Python callbacks that the SDK fires on fixed lifecycle events such as `UserPromptSubmit`, `PreToolUse`, `PostToolUse` and `Stop`, and they suit guardrails, blocking dangerous operations, audit logging and context injection. They run automatically and are invisible to the model.